**My gate checks the action name. Would a `javascript:` link slip past it?** *Browser toolset, Python SDK. The callback begins like this:*

```python
GATED = {"javascript_exec", "file_upload"}

if context.member not in GATED:
    return True
```

It would get past this check. `confirm`, the approval callable of the beta browser toolset (Python and TypeScript SDKs), receives that call under the member name `navigate`. The name isn't in `GATED`, so your code returns `True`, even though a `javascript:` URL runs script in the current page. Anthropic's documented example has the same name-based gate, and there the URL policy, the check on URLs in `navigate` calls that is passed as `url_policy` (TypeScript: `urlPolicy`), refuses `javascript:` URLs before `confirm` runs. Your driver must refuse these URLs as well.